**Startup warning for `Write(path)`, `NotebookEdit(path)` and `Glob(path)` rules**

`Write(path)`, `NotebookEdit(path)` and `Glob(path)` are forms of permission rule that Claude Code has warned about at startup since version 2.1.210. Claude Code is Anthropic's agentic coding tool for the terminal. Its changelog directs users to replace these three forms with one of the following:

```
Edit(path)
Read(path)
```